**Troubleshooting: the self-hosted Claude Managed Agents stack won't start**

These entries cover the development Docker Compose stack for self-hosted Claude Managed Agents, from unpacking the release archive to the server's first start.

*The archive contains no `compose` directory.* You have an earlier release, and the current quickstart's commands don't apply to it. Your Anthropic account team can supply the current release. If a deployment is already running on the older release, move it forward with the upgrade procedure for self-hosted Claude Managed Agents.

*Compose quits with a missing variable.* The message reads:

```text
required variable CMA_PG_USER is missing a value
```

What to do depends on whether the stack is new. For a fresh install, put this line in `.env`:

```text
CMA_PG_USER=cma_server
```

Then start the stack again:

```bash
docker compose up --build -d
```

An upgrade is a different case. Leave the line out, and follow the upgrade fix for a missing `CMA_PG_USER`.

*The server never comes up.* Before the server can start, a one-time container named `migrate` has to create the database tables and exit with status `0`. Its log is the place to look:

```bash
docker compose logs migrate
```

*The server runs, but the readiness check stays `degraded` or every turn fails.* First rule out the terminal: a `docker compose up` run where `ANTHROPIC_BASE_URL` is `http://127.0.0.1:8400` makes the server call itself. If that variable wasn't set, the server's own log names the failure:

```bash
docker compose logs -f cma-server
```